**Q: I found a vulnerability in Claude Code and confirmed that it's real. Where do I send it?**

Report it through HackerOne. The SECURITY.md file in the anthropics/claude-code GitHub repository says that Anthropic's security program is managed on HackerOne, and it asks that any validated vulnerability in Claude Code, Anthropic's agentic coding tool for the terminal, be reported through the HackerOne submission form:

```
https://hackerone.com/4f1f16ba-10d3-4d09-9ecc-c721aad90f24/embedded_submissions/new
```

The request applies to validated vulnerabilities, which matches your case, since you have already confirmed the problem. That submission form is the reporting channel that the Claude Code security policy names under its heading "Reporting Security Issues".